Sales reps at Nadia's company record "price" as the reason for nearly every lost deal. As head of product, she doubts that is the whole story and wonders whom to ask.

The competitive-brief skill in Anthropic's product-management plugin calls win/loss analysis the most actionable competitive intelligence, because it reveals why deals are actually won and lost. It lists four data sources:

- CRM notes from the sales team, which are available immediately but biased
- Customer interviews shortly after the decision, which are the most valuable and least biased
- Churned customer surveys or exit interviews
- Prospect surveys, for lost deals

So far Nadia has read only the CRM notes, the quick but biased option. By the skill's ranking, her best next step is interviewing buyers soon after they decide. Surveys of lost prospects and departed customers can add to the picture.